"Claude Tag now reads even more of the room" is an Anthropic article dated August 13, 2026, announcing an update to Claude Tag, the product that adds Claude to a Slack channel. Under the update, Claude decides when to contribute by drawing on three things: context from across the channel, its memory, and the standing instructions that users have given it. Claude now looks at all messages in the channel to determine whether it should participate unprompted.